Adding a gateway in front of Google Cloud Vertex AI with `gcp_base_url` replaces none of the other Vertex AI settings of the Claude add-ins for Excel, PowerPoint, Word and Outlook. The request path sent to the gateway still contains a region, either a Vertex AI region or `global`, and that value comes from `gcp_region`. The Google Cloud project and the Google OAuth client through which users sign in must still be identified, so three parameters stay mandatory: `gcp_project_id`, `google_client_id` and `google_client_secret`.